# Pre-Launch Checklist: Adding Server-Side Fallback to a Structured Extraction Service

Work through these items before enabling server-side fallback, which retries refused requests on another model, for a service that uses structured outputs or strict tool use.

**Availability**

- [ ] The service runs on the Claude API or on Claude Models on Google Cloud (Anthropic managed). The feature is in beta on both.
- [ ] Requests send the beta header `server-side-fallback-2026-07-01`.
- [ ] The model is supported: claude-opus-5, claude-opus-5-5, claude-opus-5-6, claude-sonnet-5-5, claude-sonnet-5-6, claude-fable-5, claude-fable-5-1, claude-fable-5-2, claude-mythos-5-1 or claude-mythos-5-2.

**If the request has a schema and the requested model is Claude 5.5 or earlier**

- [ ] Any wanted fallback model later than Claude 5.5 is listed by name in `fallbacks`. Listing it is the only way to reach it.
- [ ] The team accepts that `fallbacks: "default"` passes over models later than Claude 5.5, which can leave the refusal in place.
- [ ] The client handles `schema_enforcement_failed`. An attempt on a listed later model follows that model's rules and, rarely, stops this way.
- [ ] No request combines a listed later model with a strict server tool other than code execution. That pairing returns a 400 error.

**If the requested model or a fallback model is later than Claude 5.5**

- [ ] The schema has been checked for keywords that aren't part of JSON Schema.
- [ ] The request fits the fallback model's schema limits, which are stricter on Claude 5.5 and earlier models.
- [ ] The client can handle a final refusal. When the requested model accepts the schema but the API can't enforce it on the fallback model, no further attempt follows, whether or not the response streams. The API accepts such a request at submission, so successful test calls don't prove that fallback will work.